**Where to pass an identity token in each Anthropic SDK**

After an AWS workload obtains an OIDC token from STS, it has to give that token to the Anthropic SDK so the SDK can federate to the Claude API (Workload Identity Federation). The place to put it depends on the language. Go code uses `option.WithFederationTokenProvider()`, Java uses `IdentityTokenConfig`, and Rust calls `.identity_token()`. In C# the name is `IdentityTokenProvider`, while TypeScript writes `identityTokenProvider`. PHP drops the word "token" and uses `identityProvider`. Python's version is `identity_token_provider`.